When Anthropic has verified a developer's identity, that developer's plugins in the Claude marketplace carry the Verified developer tier. One plugin shown with this tier converts pasted Markdown into an editable Word document or an EPUB book. Pagespool makes it, and it is listed under the name Markdown to Word.